`respjson.Null` and `respjson.Omitted` are the values to compare against the result of `.Raw()` in the Anthropic Go SDK. `.Raw()` is called on a property's entry in a response struct's `JSON` metadata field and hands back the property's raw JSON. An explicit null comes back as `"null"`, which equals `respjson.Null`. An absent property comes back as `""`, which equals `respjson.Omitted`. A real value is returned in its JSON form. `Animal` below is an illustrative struct with `Name`, `Owners` and `Age` fields.

```go
var res Animal
json.Unmarshal([]byte(`{"owners": 1, "name": null}`), &res)

res.JSON.Owners.Raw()                  // "1"
res.JSON.Name.Raw() == respjson.Null   // true
res.JSON.Age.Raw() == respjson.Omitted // true
```